# Troubleshooting: "Allow for all tasks" is grayed out in Cowork

**Applies to:** Claude Team and Enterprise organizations whose members see Chat and Cowork as separate options.

**Symptom:** Claude asks to use a connector tool during a Cowork task, and the member can't select "Allow for all tasks" in the approval dialog. A member who saved an always-allow preference for a write tool earlier is also being asked again in each task.

**Cause:** The organization setting **Allow "Always allow" for connector tools** is off, which is its default. It decides whether members may skip per-task approval for connector tools that can make changes. While it is off, "Allow for all tasks" stays grayed out even when organization-wide tool policies allow the tool, and saved always-allow preferences for write tools aren't honored.

**Fix:** An owner turns the setting on in **Organization settings > Capabilities**. Until that happens, members approve these tools task by task.

**If a tool that only reads data is affected:** A read-only tool is exempt only when its connector annotates it as read-only. Most custom connectors carry no such annotations, so Cowork gates every tool on them.

**If the setting is already on, on an Enterprise plan:** Look at the member's custom role grants. The setting operates alongside those grants, and whichever layer is most restrictive wins.

**If a task runs without these prompts:** Two cases fall outside the setting. It doesn't cover scheduled tasks, and it doesn't cover tasks on a member's computer in Automatically approve mode, the mode in which Claude keeps working without stopping to ask about each step.